Getting and updating go-to-market (GTM) context from Claude involves a pair of tools, `get_gtm_context` and `update_gtm_context`. Audiences are covered by another pair, `browse_audiences` and `get_audience`, while engagements have the single tool `browse_engagements`. These five are among the 21 tools of the ZoomInfo connector, as shown on its Claude marketplace listing.